**My Claude Code mod needs to block certain prompts before Claude ever sees them. How?**

Handle `prompt.submit`, the event for a submitted prompt, and return `{ drop: 'the reason' }` without calling `next`. In a mod hook, `next` hands the event to the next handler and finally to Claude Code's own behavior, so skipping it keeps the prompt from being sent.

```javascript
on('prompt.submit', async ($, e, next) => {
  if (/force push/i.test(e.text)) return { drop: 'Force pushes are off limits here' }
  return next(e)
})
```

The person doesn't lose what they typed. Their text goes back into the prompt input, and they see `Prompt dropped by a hook:` followed by your reason. Some prompts still get through: when you drop after calling `next`, when the hook fails first, and for a forked skill's `/command`.